Qonto MCP is the connection through which the Qonto plugin in the Claude marketplace brings a user's business account into Claude. Once it is connected, Claude can manage clients, products, and quotes in that account. Claude can also issue and track client invoices and credit notes, and it can review supplier invoices that are pending.